Each morning a coffee roaster's Go scheduler pulls yesterday's saved Claude API requests from a database. It needs to read the model name for a log line and then send each request with nothing missing.

With the Anthropic Go SDK, two calls cover both needs. `UnmarshalJSON` fills the fields of `MessageNewParams` so that code can read them, and `param.SetJSON`, which needs SDK v1.20.0 or later, attaches the raw bytes `b`:

```go
var params anthropic.MessageNewParams
if err := params.UnmarshalJSON(b); err != nil {
	panic(err)
}
param.SetJSON(b, &params)

b2, _ := json.Marshal(params) // the stored JSON, not the fields
```

The pattern also suits JSON from middleware or a previous request. A value that is itself a union, such as a single `MessageParam` or `ToolUnionParam`, is the exception and must skip `UnmarshalJSON`.